"I'll pick something now and fix it once we've signed," says the admin for a coffee roaster's blend-notes assistant, looking at questions about who uses the company's Claude organizations.

Those questions come from the Verification Portal (portal.anthropic.com) during enrollment in Enterprise Frontier Safeguards (EFS), a beta on Claude Platform. Before the terms are accepted, the portal can ask how the company uses the organization and the other organizations linked to it, and whether each one processes protected health information (PHI). The answer about use can take effect immediately.

Picking **Customer use**, the answer for products that people outside the business use, ends access that is only for internal use and can block some requests. The admin also can't switch back to **Internal use** alone; that takes contacting Anthropic support. Since only the roaster's staff use the assistant, the admin should confirm that for each organization and then answer **Internal use**.